**How a Claude Tag session's requests carry a secret it never receives**

When a Claude Tag session sends a request to an outside service for which a Bundle holds a secret, Claude Tag is what attaches that secret to the request. The session itself is never handed the value. A secret stored and applied this way is called a Bundle credential, and in the beta Claude Tag organization API of the Claude API it appears as a `BetaClaudeTagBundleCredential` object.